**Outcomes of a failed prefix check**

A failed prefix check on Claude Haiku 5.5 has two possible results: the Messages API might return a 400 error, or it might not. The check relates to what precedes a thinking block (the model's reasoning content), namely the `system` prompt, the `tools` and earlier messages, which must stay unchanged for the block to be valid. Code that can modify any of these should identify and handle both results.